**Q: Bullet-heavy slides. Can Claude make them visual? Also, can it use information from outside the file?**

Yes on both counts, with Claude for PowerPoint, the add-in offered on Pro, Max, Team, and Enterprise plans. It converts bullet points into diagrams and into native PowerPoint charts, meaning visuals you can edit directly in PowerPoint instead of static images. A prompt such as "Turn these bullets into a process flow diagram" is enough to start. For material that isn't in the deck, Claude for PowerPoint can pull in external context through its connectors.